**How to write a Claude Code hook in five steps**

A hook tells Claude Code to run something automatically when an event occurs.

**Step 1: Pick the file.** Put shareable hooks in the repository's `.claude/settings.json`, hooks for all of your projects in `~/.claude/settings.json`, and uncommitted personal ones in `.claude/settings.local.json`. Project-level settings take precedence over user-level settings, and organizations can use enterprise-managed policy settings.

**Step 2: Pick the type.** Use `"type": "command"` for a shell command, or `"type": "prompt"` with a `"prompt"` field. The claude.com article "Claude Code power user customization: How to configure hooks" (December 11, 2025) uses the prompt type in its Stop example, which asks whether the task is complete and expects 'complete', or 'continue' with the remaining work. Its SubagentStop example, for subagents created via the Task tool, uses this entry:

```json
{
  "type": "prompt",
  "prompt": "Evaluate the subagent's output. Verify the task was completed correctly and the results meet quality standards. If the output is satisfactory, respond with 'accept'. If issues exist, respond with 'reject' and explain what needs to be fixed."
}
```

**Step 3: Plan the response.** When exit codes are too coarse, return structured JSON. Fields include `decision` (approve, block, allow or deny), `reason` (explanation shown to Claude), `continue` (lets Stop hooks force continuation) and `updatedInput` (changes tool parameters before execution).

**Step 4: Allow for execution rules.** The default timeout is 60 seconds and can be configured per hook. Hooks matching the same event run in parallel, and identical commands are deduplicated automatically.

**Step 5: Harden the command.** The same article suggests validating and sanitizing stdin input, quoting shell variables against injection, giving scripts absolute paths, and not processing sensitive files like `.env` or credentials.